**Two things I'm unsure about in Claude Code. If I resume a session that was in a worktree, where do I land? And do plugins that track a ref pick up upstream commits without a reinstall?**

Claude Code 2.1.81 (March 20, 2026) covered both. Resuming a session that was in a worktree was changed to switch back to that worktree, so you return to where the session had been working.

For plugins, the release improved freshness: ref-tracked plugins began to re-clone on every load in order to pick up upstream changes. That re-clone behavior was described for ref-tracked plugins specifically.